**ONBOARDING.md in the riv2025-long-horizon-coding-agent-demo repo says one thing and the code seems to do another. Which should I trust, and how old is that guide?**

Trust the code. The Developer Onboarding Guide (ONBOARDING.md) in anthropics/riv2025-long-horizon-coding-agent-demo was generated from the codebase as of `2026-02-25` on branch `main`. It settles conflicts in its own closing note: "If you find something that doesn't match reality, the code is ground truth — update this doc." Bear in mind that the repository, built for the AWS re:Invent 2025 demo, is archived and no longer maintained, and its README says issues and pull requests will not be reviewed.